**Code review: a Python helper that polls the inclusion endpoint forever**

A pull request adds this helper to a verifier for Access Transparency events. It calls the transparency log, a beta feature of the Compliance API, for an inclusion proof: evidence that one event is in the organization's log.

```python
import os, time, requests

URL = "https://api.anthropic.com/v1/compliance/transparency_log/inclusion"
HEADERS = {
    "x-api-key": os.environ["ANTHROPIC_COMPLIANCE_ACCESS_KEY"],
    "anthropic-version": "2026-10-21",
}

def get_proof(leaf_index):
    while True:
        r = requests.get(URL, params={"leaf_index": leaf_index}, headers=HEADERS)
        if r.status_code == 200:
            return r.json()
        time.sleep(5)
```

**What is right.** The request carries `leaf_index`, the one mandatory query parameter, an integer of zero or more. Omitting `organization_id` is allowed, since that string parameter is optional.

**Comment 1: say where the argument comes from.** Callers should pass the `transparency_log_leaf_index` that the Activity Feed put on the event. An activity ID is no substitute, because this endpoint finds events by position only. Every caller already has the position, as it is delivered with the event.

**Comment 2: `400` must leave the loop.** That status means `leaf_index` was absent or was something other than a non-negative integer. Sending the same value again cannot fix it, so raise an error.

**Comment 3: `404` deserves a wait, but a bounded one.** A checkpoint is the log's signed commitment to all entries so far, and `404` says the newest published checkpoint does not reach this position. If the feed really served the index, the gap is temporary: a covering checkpoint follows shortly, and pausing before another attempt is correct. A position the feed never served draws the very same `404`, with no promise that it is ever covered, and nothing in the response separates the two. A mistyped index could therefore keep this `while True` spinning indefinitely. Cap the attempts.